**A copied runbook with the wrong deadline**

When a pet-sitting marketplace added a workspace on Claude Platform on AWS, a developer copied the storage-outage runbook from its Claude Platform workspace, including the line "about three days before data is lost." Both workspaces use Enterprise Frontier Safeguards (EFS, in beta) with Amazon S3 buckets, yet that figure fits only one of them.

If Sealed Safety Data (encrypted prompts, responses, and model reasoning) can't be written to an S3 bucket, Anthropic retries for a limited time and then deletes it:

- On Claude Platform, deletion comes about 72 hours after the request.
- On any other platform, it can come as early as about a day after the request.

The new runbook needs the one-day figure, counted from the request and not from when someone spots the failure. Both runbooks should say to tell the Anthropic account team immediately.